**Exercise with solution: a nightly job that may be interrupted**

*Problem.* A Claude Enterprise organization uses the beta Admin API for project tags (`ce-project-tags-2026-10-09`), which label claude.ai projects by category. Its `cost_code` tag key accepts only the values on its list. A nightly Python job must add new codes to that list and then tag one project. The job sometimes stops halfway and restarts from the top. Is a restart harmful, and what happens to a project marked private?

*Solution.*

```python
import anthropic

client = anthropic.Anthropic()

for code in ["CC-4410", "CC-2075"]:
    tag_value = client.beta.organization.apps.project_tag_keys.values.create(
        "tkey_011CApj74oBi3YEPAowfXi4W",
        value=code,
    )
    if tag_value.archived_at is not None:
        print(f"{tag_value.value} is archived")

client.beta.organization.apps.projects.tags.update(
    "claude_proj_01KGp4eZNug9ri4kE35RSppq",
    tags={"cost_code": "CC-4410", "team": "research"},
)
```

The loop exists because each request adds a single value. For a large first load, an organization owner can instead import a CSV file on the tags page, `https://claude.ai/admin-settings/tags`.

Rerunning the loop does no harm. A value that is already listed comes back unchanged in a `project_tag_value` object with `project_tag_key_id`, `value`, `created_at` and `archived_at`. The check on `archived_at` is there because a timestamp in that field means the value is archived.

The update can't leave the project half-tagged by a refusal: if the API refuses `cost_code` or `team`, neither one changes. Tags that the request doesn't name are left alone, and the `project_tags` response lists all of the project's tags afterward.

A private project gets tagged like the others. The Enterprise Admin API key, here with the `write:project_tags` scope, reaches further than a person and can read and set project tags on private projects, given the matching scopes. Keep sensitive information out of the codes, because every member can see them.